**Q: My understanding is that the gates Claude Security proposes shouldn't change anything for someone running a stock install. Is that correct?**

Yes, and it is the hard requirement for gate design. In Stage 1 (Default Attack Surface Reduction) of the Claude Security plugin's attack-surface-analysis skill, a reachability gate is a change that puts code out of an attacker's reach when that code is reachable by default but unused by default functionality. The skill states the rule this way: "a fresh default install behaves identically with every gate applied." Claude's role here is to maintain the developer's original intent while reducing what is reachable, so the condition applies to all the gates applied together.